A renewal within 90 days calls for meeting prep that stresses risk and health signals, while an open deal calls for prep that stresses deal signals. Both situations receive Full research depth, so the difference between them lies in what the research emphasizes. The open deal case is labelled an active opportunity. These two instructions to Claude are found in the briefing guide of the weekly-prep-brief skill, part of the Common Room plugin in Anthropic's knowledge-work-plugins repository.